A frozen system prompt is one that a Claude API application renders a single time, when the conversation starts, and saves as bytes alongside that conversation. Each later request sends the saved bytes, not what the current turn would render, regardless of restarts, deploys, template updates or new client versions. Preserved thinking requires this: on Claude Fable 5.2 and 5.1, Claude Mythos 5.2 and 5.1, Opus 5.5+, Sonnet 5.5+ and Claude Haiku 5.5, a `thinking` block's `signature` records the top-level `system` prompt, and the API demands a match on replay. Changes go out as appended messages.